**Finding a project's files and scheduled work**

To locate a file that a thread produced in a Claude Code project, or to see the files and folders you added yourself, open the Overview pane beside the conversation and click **Context**, the tab beside **Threads**. To see which cloud scheduled tasks Claude created from the project, click the **+** that follows the tabs and pick **Scheduled tasks**. A project, in public beta on Pro, Max, Ultra, Team, and Enterprise plans, is one ongoing conversation where Claude starts a thread for each task you send.